Checking progress on a command that `claude mcp serve` left running in the background means reading its output file, whose path Claude Code v2.1.295 and later reports in `backgroundOutputPath`. One route is for your MCP client to open the file itself. The other goes through the server: send the path as the `file_path` argument. With no other arguments you receive just the first page, or an error when the file exceeds the size limit. The server tool that takes this argument is `Read`.